Half of a brewery's operations repository answers distributor emails through the Messages API. The other half runs an inventory agent on Claude Managed Agents (beta), Anthropic's hosted surface for stateful agents. In a hurry, Anneke tells Claude Code which model she wants and nothing more, then worries that both halves are being rewritten.

Nothing has been edited yet. She ran `/claude-api migrate`, the model-migration subcommand of the `claude-api` Agent Skill bundled with Claude Code. A prompt that names only the target model leaves the scope unclear, so the skill asks first. Anneke can choose the entire working directory, a subdirectory or a list of files. That question is identical for Messages API code and Managed Agents code.

Naming the scope in the prompt settles it up front:

```text
/claude-api migrate everything under src/ to the latest Claude Opus model
```